**The model behind the find action (browser-use-demo)**

The `find` action in `browser_use_demo/tools/browser.py`, part of the browser-use-demo quickstart in anthropics/claude-quickstarts, had its model changed on 9/29/26:

```
old: claude-3-5-sonnet-20241022
new: claude-sonnet-5-5
```

The old model is retired and returns 404. That error had been swallowed in the same way as a `TypeError` from the `temperature` argument, which had made `find` always fall back to plain text search.